Matching client to endpoint is the choice that remains after running `npm install @anthropic-ai/bedrock-sdk`, the Amazon Bedrock package for the Anthropic TypeScript SDK. Traffic that goes to `bedrock-runtime` through the `InvokeModel` API calls for the client named `AnthropicBedrock`. Traffic that goes to `bedrock-mantle` calls for the client whose name carries the matching suffix, `AnthropicBedrockMantle`. Both paths reach Claude on Amazon Bedrock from TypeScript.